The default for `injection_location`, which decides whether an environment variable secret goes into request headers, bodies or both, varies with how the credential is created in Claude Managed Agents (beta). A create request that omits the object altogether gets both `header` and `body` enabled. A credential made in the Claude Console gets header injection alone, unless body injection is enabled in the Console form during creation. Two vault credentials created without an explicit choice can thus have different scopes.